The "Ostrich Pattern" is the name that the risk assessment skill (Skill 2) in Anthropic's bio-research plugin gives to avoiding the scary experiment in a research project. The image is of an ostrich burying its head in the sand while existential risks are put off. The skill tells scientists to watch for the pattern by asking, "Are you avoiding the scary experiment?" It describes the avoidance as human nature, and also as a critical failure mode.